Claude's Microsoft 365 connector handles requests differently depending on account type and on write actions, which are its abilities to change things in Microsoft 365. Anything that names SharePoint or Teams, such as "Find the Q4 strategic planning document in SharePoint" or "What discussions happened in Teams about the marketing campaign?", requires a work or school account. Anything that changes data, such as drafting a reply to an email or scheduling a 30-minute meeting, requires write actions. Without write actions, Claude can still read and search.